**Replacing a product with a sum in Claude cost searches**

Testing each pairing of Claude model tier and effort notch requires (tiers × effort notches) eval cells. Following only the line that separates cells passing the quality floor from cells failing it needs about (tiers + effort notches), and it avoids the costliest corner of the grid. The method starts in the grid's top-left cell and moves monotonically along that line. It is called the staircase walk.